**Q: Is there a separate setup step before `/commit` and the other Commit Commands show up? I was told they just come with Claude Code.**

What you were told matches the plugin's README. The installation notes for Anthropic's Commit Commands Plugin say that the plugin is included in the Claude Code repository and that "The commands are automatically available when using Claude Code." That statement covers all three slash commands: `/commit`, `/commit-push-pr` and `/clean_gone`. Having the commands available is distinct from meeting their requirements, though. The same README says Git must be installed and configured, the repository needs a remote, and `/commit-push-pr` needs the GitHub CLI (`gh`) installed and authenticated.